Guaranteed deletion of data is not something that an expiry time on a Claude Files API file provides. Anyone planning data handling around uploaded files should keep the two ideas apart and understand the platform's file expiration behavior before depending on it. This caution applies to the Anthropic Go SDK upload parameter, used through `client.Files` on version 1.65.0 or newer without a beta header, named `ExpiresInSeconds`.